# How to Start a Buyer List with the Investment Banking Plugin

This guide covers the `/buyer-list` command of the Investment Banking plugin, published in Anthropic's anthropics/financial-services repository on GitHub. Use it in a sell-side process, meaning work for the seller of a company, when you need a buyer universe: a collection of potential acquirers that includes both strategic and financial buyers.

**1. Load the plugin.** The plugin's README gives this command, and offers copying the plugin to your project's `.claude-plugin/` directory as an alternative:

```bash
claude --plugin-dir /path/to/investment-banking
```

**2. Decide what to pass.** The command's argument hint is `[company or sector]`, so either kind of input is accepted. The README's command table shows the shorter form `/buyer-list [company]`.

**3. Run the command.** What Claude is instructed to do depends on whether you supply an argument:

| What you type after `/buyer-list` | What the command tells Claude to do |
|---|---|
| A company | Use that company |
| A sector | Use that sector |
| Nothing | Ask you for the target company details |

If you run it without an argument, have the details of the target company ready, because the command has Claude request them from you in that case.

**4. Know what is loaded.** The command instructs Claude to load the plugin's `buyer-list` skill and build the universe of potential acquirers with it. Its wording is: "Load the `buyer-list` skill and build a universe of potential strategic and financial acquirers." The command and the skill carry the same name but are listed separately in the README, `/buyer-list` among the commands and `buyer-list` among the Deal Materials skills.